The Privacy.com plugin for Claude provides ten tools for working with virtual cards and transactions. Their names, in the order of the plugin's Claude marketplace listing, are:

```
get_card
get_pan
list_cards
list_transactions
close_card
create_card
pause_card
unpause_card
update_card_memo
update_card_spend_limit
```

Two of the names begin with `get_`, two with `list_` and two with `update_`, while the other four begin with `close_`, `create_`, `pause_` and `unpause_`.